EFS stands for Enterprise Frontier Safeguards, which an organization building on the Claude API can offer to its end customers, the customers who use Claude through its product or platform. Offering EFS involves accepting the Enterprise Frontier Safeguards terms. It is a separate path related to user profiles, meant for organizations that accept those terms and offer EFS to their end customers.